# Document review with Claude Tag

Claude Tag, which a team addresses in Slack by mentioning `@Claude`, can check documents against a standard the team has written down and report what it finds. The documents stay in a connected tool, meaning an outside service linked to the Slack channel. Reviews come in five shapes: a check of one document, a batch review, a pass through a filing list, a comparison with an earlier review, and a weekly sweep that runs on a schedule.

A review begins with an ordinary Slack message. You paste the request into the channel where the review belongs and mention `@Claude`. Claude opens the documents and the criteria in the connected tool, reports its progress in the thread of that message, and delivers the findings in the same thread.

The criteria need no special format. A checklist works, and so does a policy document or a filing list. Whatever the team already measures its documents against can serve as the standard.

One kind of connection is required. The channel needs a "Knowledge and docs" connection, such as Google Drive, Notion or Confluence. Claude depends on it for both sides of the comparison, because the documents under review and the checklist or policy are read from these tools.

Findings should be read by a person before anyone acts on them, and the depth of that reading should match what is at stake. A finding with small consequences calls for less scrutiny than one that decides something important. When a finding needs checking, reply in the same thread and ask Claude to show its work.